"How did the last two weeks of work actually go?" asks an engineering manager who does not want to export records from several tools by hand. In Graph, the LaunchNotes developer productivity product, that question becomes a data pipeline. CEO Tyler Davis said in Anthropic's case study, "Graph functions as an ETL platform with Claude managing the data pipelines." ETL stands for extract, transform, load. Davis gave a matching example. When an engineering manager asks for sprint analysis, Graph creates a pipeline that pulls data from Linear and GitHub, processes it, and delivers meaningful results. The manager makes the request, and Claude, which LaunchNotes accesses in Amazon Bedrock, manages the pipeline.